Accenture's outlook in Anthropic's 2026 State of AI Agents report forecast that in 2026 AI agents will become essential enterprise tools, handling complex workflows and team collaboration at scale. The firm identified conversational interfaces as the key enabler. By that term it meant interfaces that let users interact with AI through natural dialogue rather than rigid commands.